**Q: We moved to a newer Opus model and the token counts for the exact same documents went up noticeably. Is something broken?**

Probably nothing is broken. Claude models don't all split text into tokens the same way, and Claude Opus 4.7 and later models can split the same text into up to about 35 percent more tokens than earlier Claude models. That figure is an upper bound, so don't use it as a fixed multiplier. If you moved from an earlier model to Claude Opus 4.7 or later, higher counts on identical documents are consistent with this. To get the right number, call `client.messages.count_tokens()` in the Claude API with the new model, and check whether documents still fall under any token limit your app sets.